Claude Sonnet 3.5, now retired, was the model that accompanied the debut of Claude's text editor tool on October 22, 2024. The debut version covered viewing, creating and editing files, and it did so with the commands `insert`, `view`, `undo_edit`, `create` and `str_replace`, five in all. In the tool's change log, that initial release is identified as `text_editor_20241022`, the earliest of the dated versions.